Applying effects or filters to Zoom meeting video, building a custom rendering engine, or needing full control of every pixel all depend on access to raw frames, which SDK rendering through `ICustomizedVideoContainer` does not provide. For these needs, the Zoom plugin's Meeting SDK (Windows) skill in Anthropic's knowledge-work-plugins repository directs developers to take the decoded frames, delivered as `YUVRawDataI420*`, and draw them with their own engine. The skill calls this the Self-Rendered approach, built on `IZoomSDKRenderer` with raw data.